**Q: If I clone Anthropic's life-sciences repo, are the protein structures for the Binder Gauntlet sample already in there?**

No. The sample in `binder-gauntlet/sample` redistributes no data from the Protein Data Bank (PDB) or UniProt. You fetch the files yourself with the supplied script, `fetch-sample.sh`, under each database's own terms: PDB archive data carry a CC0 1.0 public-domain dedication, and UniProt uses Creative Commons Attribution 4.0. The target is the IgV domain of human PD-L1, offered as a public target for a first run at designing de novo miniprotein binders. According to the sample README, everything fetched is public, and no sequence or structure comes from a customer, a sponsor or an unpublished source.